The **Egress** section of the in-app configuration window in Claude Desktop on 3P automatically includes two hosts when `inferenceFoundryResource` and `inferenceFoundryTenantId` are set. One is the Microsoft Foundry endpoint, and the other is `login.microsoftonline.com`, which the Entra ID sign-in flow reaches. The network has to allow outbound traffic to both. If requests are routed through a gateway, the section shows the gateway's host in place of the resource host.